A product manager at a software firm is hunting for a feature idea and suspects that data his company already collects could make generic AI answers specific to each customer. Vanta's experience is a documented example.

Vanta, a trust management platform, generates fixes with Claude when a customer's compliance test fails. According to Iccha Sethi, VP of Engineering at Vanta, the idea for tailoring those fixes came from one of its engineers. "An engineer had a breakthrough insight: we already track which cloud provider each customer uses," Sethi said. Vanta realized it could use that knowledge to automatically generate tailored solution templates or specific AWS CLI (command-line interface) commands, which customers could apply immediately to resolve their compliance violations. The system Vanta built determines the customer's cloud provider and generates the fix for it.